**`parse` on a Python or TypeScript thread helper**

`thread.parse(...)` is how the Python and TypeScript Claude SDKs return a turn's structured output already parsed. It is a method of the helper for message threads, the beta feature (header `message-threads-2026-08-12`) in which later requests carry only new messages.

```python
thread.parse(...)
```

The result follows the output format that the helper was created with. Calling `parse` on a later turn doesn't give you a chance to pick another format.